Austin Lau, the Anthropic growth marketer who built a Figma plugin and a Google Ads copy workflow with Claude Code, compared his experience with earlier years in an article dated January 26, 2026. A few years before, he said, someone with an idea for such a workflow would probably have needed a team of engineers for support. With a tool like Claude Code, he can build these things as a non-technical marketer. In his words, "the gap between 'I wish this existed' and 'I can actually build this myself' is actually much smaller than people realize."